Ending Enterprise Frontier Safeguards (EFS) for a customer is a two-part job for a platform that serves the customer on Claude Platform. The platform first moves the customer's traffic off EFS. It then removes the eligibility mark from the customer's user profile, except when it will go on serving that customer with zero data retention (ZDR). Deleting the user profile is another route, since deletion removes the mark as well.